# Threat model for a Linked billing back end

Linked billing is a beta feature of Claude Platform OAuth. A customer approves your app once, and your back end then charges Claude API requests to that customer's Claude organization. The table lists what can go wrong and the control for each case.

| Threat | Control |
| --- | --- |
| The callback at your redirect URI arrives from a different browser than the one that started the approval | Compare its `state` with the value you stored. Stop if it is absent or different. |
| The callback did not come from Claude | Require `iss` to equal `https://identity.anthropic.com/users`. Stop if it is absent or different. |
| A failed approval is recorded as a link | After those two checks, look for an `error` parameter in place of a code. It means no connection was made. |
| Customer credentials are exposed | Keep `access_token` and `refresh_token` as secrets. |
| Customer credentials are lost | Save them when the code exchange responds, because they are returned only once. |
| One customer pays for another's usage | Check the user profile ID on every request. |

The last threat produces no signal. When the `anthropic-user-profile-id` header on a customer-billed request names a different linked customer's profile, Anthropic charges that other organization and returns no error.

The `access_token` has limited reach. It is the customer's own token, distinct from your service account's, and it can bill only that customer, for up to 1 hour. The `refresh_token` exists only if you requested `offline_access`, and it obtains new access tokens. To replace a lost one, you must unlink the customer and have them link again.

Storing the tokens is worthwhile even when you bill as your operator service account, because using a separate credential for each customer depends on them. The `connection_id` belongs with the customer's record so that your back end can end the connection later. The response never names the organization that was linked.